# How to request structured JSON from an agent in TypeScript

These steps use the TypeScript Claude Agent SDK, which must be installed first. The goal is an agent that researches a company and returns three fields as data instead of prose.

**1. Describe the data.** Write a JSON Schema, which lists the properties and types you expect. A plain object is enough. In the schema below, `company_name` and `headquarters` are strings, `founded_year` is a number, and `company_name` is the only required property.

**2. Hand the schema to `query()`.** In TypeScript the option is `outputFormat`, placed inside `options`, and its value is `{ type: "json_schema", schema: schema }`. The Python SDK spells the same option `output_format`.

**3. Iterate over the messages.** Loop over the messages from `query()` with `for await`.

**4. Read the result.** Once the agent finishes, the result message carries a `structured_output` field containing the data that was validated against your schema.

```typescript
import { query } from "@anthropic-ai/claude-agent-sdk";

const schema = {
  type: "object",
  properties: {
    company_name: { type: "string" },
    founded_year: { type: "number" },
    headquarters: { type: "string" }
  },
  required: ["company_name"]
};

try {
  for await (const message of query({
    prompt: "Research Anthropic and provide key company information",
    options: { outputFormat: { type: "json_schema", schema: schema } }
  })) {
    if (message.type === "result" && message.subtype === "success" && !message.is_error && message.structured_output) {
      console.log(message.structured_output);
    }
  }
} catch (error) {
  console.error(`Session ended with an error: ${error}`);
}
```

A successful run logs an object such as `{ company_name: "Anthropic", founded_year: 2021, headquarters: "San Francisco, CA" }`.